**Staying on Opus 4, Sonnet 4.6 or Haiku 4.5 and needing JSON**

A service that hasn't moved to a 5-series Claude model can still receive replies shaped by a JSON schema, provided its model is a supported one. For Haiku that means `claude-haiku-4-5-20251001`, and for Sonnet `claude-sonnet-4-6`. Opus users have four choices, from `claude-opus-4-5-20251101` through `claude-opus-4-6` and `claude-opus-4-7` to `claude-opus-4-8`. Those are the 4-series models that support the stable feature named structured outputs.